A U.S. public sector security team that wants to start working with Claude Mythos 5.2 in AWS GovCloud (US) begins with an application. The person who applies is the account owner or admin, acting for the team. As Anthropic stated on November 30, 2026, that application goes through the company's Cyber Verification Program.